**A tool that Claude and the prefix check can't see yet**

Some tools in a request can be edited or deleted mid-conversation without harming thinking on Claude models with preserved thinking, because nothing has referred to them so far. The first message or tool search result that refers to such a tool ends this freedom, and later edits count as changes. These tools are declared with `defer_loading: true`. Switching that setting on or off is itself a change to `tools`, and deferring every tool can produce a 400 error whose text names `defer_loading`.